**I'm building a folder-style browser for a memory store on Amazon Bedrock. How do I get one level at a time instead of every nested memory?**

Set the optional `depth` query parameter to `1`. In the Claude API beta on Amazon Bedrock, `depth` tells List Memories how far below `path_prefix` (the path filter) to go. The default, `0`, lists every memory beneath the prefix. With `1` you get only the direct children, and anything deeper is grouped into `memory_prefix` items, which are rollup markers that stand in for the deeper memories.

```
GET /anthropic/v1/memory_stores/{memory_store_id}/memories?path_prefix=/notes/&depth=1
```

The maximum is `1`, so you cannot ask for two or three levels in a single request.